To uncover what is changing for engineering teams as they rethink how they work with AI, Anthropic has Boris Cherny interview technical leaders about their use of Claude Code, their organization design and their changing workflows. Cherny created Claude Code, and the series carries his name: "Office Hours with Boris Cherny." DoorDash co-founder and CTO Andy Fang was the guest for the installment called "Building the case for leaders who ship with DoorDash."